Five aspects frame how Claude is told to capture the visual essence of an aesthetic movement in writing: visual hierarchy, composition and balance, scale and rhythm, color and material, and space and form. The text that covers them is called a design philosophy, and it is written before any artwork is made. The list comes from canvas-design, Anthropic's visual art skill in the anthropics/skills GitHub repository.